The Anthropic Rust SDK, which is in public beta, supports three ways to authenticate: an API key, Workload Identity Federation, or an `ant` CLI profile. Besides the Claude API, it works with Amazon Bedrock, Claude Platform on AWS, Claude Models on Google Cloud in both the Anthropic managed and Google managed forms, and Microsoft Foundry.